The manuals for Ableton Live, Push, Move and Note each have a matching search tool that Claude can use when answering questions about Ableton products. The Live manual corresponds to `search_live_manual`, the Push manual to `search_push_manual`, the Move manual to `search_move_manual` and the Note manual to `search_note_manual`. All four come with Ableton Knowledge, the experimental plugin that Ableton made for Claude.